Asked about liability caps during onboarding, a startup's first lawyer shrugs and says "reasonable market terms". The cold-start-interview skill of the `commercial-legal` plugin, in Anthropic's claude-for-legal repository, tells Claude not to turn an answer like that into a generic playbook. Claude is to push gently instead: "Give me a number. When a vendor says 24-month cap, do you counter or sign?"

Two other warnings in the skill shape his experience. Claude should not promise things the plugin's other skills can't deliver, so it is told to check what skills exist before offering them. It also should not run the interview on every session. It checks the plugin config first, at `~/.claude/plugins/config/claude-for-legal/commercial-legal/CLAUDE.md`, and if that file is already populated, setup is done.